Three widgets sit on a literary agency's finance screen: spend per billing code, spend per claude.ai project, and a grand total. The developer was about to build all three by regrouping one large download. The Usage and Cost Analytics API can return each shape directly, because the group-by values determine the rows.

The starting point in the Python SDK groups by project and by a project tag, the label an organization puts on a project, here with the key `cost_code`:

```python
group_by=["claude_project_id", "tags.claude_project[cost_code]"]
```

Dropping `claude_project_id` yields one total for each tag value. Dropping `tags.claude_project[cost_code]` instead yields one total for each project. With neither value, the response is a single row covering the whole range. Each request can span up to 31 days. Grouping by project or tag is in beta and open only to Claude Enterprise organizations with access to project tags.